**Allowing or blocking requests in Claude Tag sessions**

An organization that wants to allow or block requests in the sessions that can use a Claude Tag Bundle (a set of grants attachable to Slack channels and workspaces) adds an entry to that Bundle's domains. If the environment is Anthropic-hosted, the entry leaves some traffic untouched: Claude's fetch tool, API requests on GitHub, and Git operations on GitHub. The entry is a Bundle Domain, and the beta Claude Tag API endpoint that makes one is Create Bundle Domain.

```http
POST /v1/organizations/claude_tag/bundles/{bundle_id}/domains
```